**I thought the Default spend limit in Claude Tag was only for channels. Does it touch DMs at all?**

It does. The **Default spend limit**, set at `claude.ai/admin-settings/usage/claude-tag`, applies to each Slack channel that has no limit of its own, and it also caps one-to-one DMs from workspace members who haven't connected a Claude account. Those DMs can bill to your organization, normally up to $50 of usage for each member. When the **Default spend limit** is below $50, each member's DMs stop at that lower amount instead. With the limit at $20, for example, each of these members is cut off at $20. When the limit is 0, none of these DMs bill to your organization.